**I want an agent that can read and search code, with anything needing approval refused automatically. What's the config in TypeScript?**

In the Claude Agent SDK, combine an allow list with the `dontAsk` permission mode, which turns prompts into denials:

```typescript
const options = {
  allowedTools: ["Read", "Glob", "Grep"],
  permissionMode: "dontAsk" as const
};
```

Calls to `Read`, `Glob`, and `Grep` are approved, except for reads from network paths and the actions no mode auto-approves. Any other call that would prompt gets denied, although a mod you installed can still approve some of them.

Calls needing no approval in `default` mode, such as read-only Bash commands, still run even when unlisted.